# Troubleshooting: an MCP server works in the terminal but fails in Claude Desktop

**Symptom.** A Model Context Protocol (MCP) server on the stdio transport runs correctly from the command line, but fails when Claude Desktop launches it from `claude_desktop_config.json`. The same reasoning holds for any stdio-based MCP client.

**Where to look first.** Most MCP clients, Claude Desktop included, expose logs and connection state, so read what the client reports.

**Cause 1: relative paths.** On the command line, the working directory is wherever the command was run, so `./data` resolves. A client could be started from anywhere, so the working directory of a server it launches may be undefined, such as `/` on macOS. Use absolute paths in the configuration and in `.env` files:

```json
{
  "mcpServers": {
    "filesystem": {
      "command": "npx",
      "args": [
        "-y",
        "@modelcontextprotocol/server-filesystem@2.4.1",
        "/Users/username/data"
      ]
    }
  }
}
```

**Cause 2: missing environment variables.** A server launched over stdio automatically inherits only a limited subset of environment variables, and the exact set depends on the platform. Add an `env` key to the server's entry, for example `"env": {"MYAPP_API_KEY": "some_key"}`, to supply your own variables or override the defaults.

**Other startup causes.** Common startup problems fall into three groups:

- Path issues: a wrong executable path, missing required files, or permission problems. Try an absolute path for `command`.
- Configuration errors: invalid JSON syntax, missing required fields, or type mismatches.
- Environment problems: missing variables, incorrect values, or permission restrictions.